Contact and account work in Reply.io has named tools when it is done from Claude: `reply_add_contact_note`, `reply_add_account_note`, `reply_change_contact_owner` and `reply_blacklist_contact`. Domain blacklists have `reply_add_blacklist_domains`. The inbox has `reply_change_inbox_category`, and tasks have `reply_complete_task`. For mailboxes there are `reply_bulk_tag_email_accounts` and `reply_connect_email_account_warmup`. Each is included in the tools listed for Reply.io MCP for Claude, a plugin in the Claude marketplace.